**Is there a helper for tool results, or do I assemble unions manually?**

*Writing my own tool loop against Claude in Go, and the nested param structs are wearing me out. Shortest way to return what my function computed?*

Two helpers in the Anthropic Go SDK cover it. `anthropic.NewToolResultBlock(id, content, isError)` builds a `tool_result` block: the first argument is the ID of the `tool_use` block being answered, the second is your output, and the third flags an error. `anthropic.NewUserMessage(blocks...)` then wraps those blocks as a user turn.

```go
toolResults = append(toolResults,
    anthropic.NewToolResultBlock(block.ID, result, false))

messages = append(messages, anthropic.NewUserMessage(toolResults...))
```

`NewUserMessage` is variadic, so all results go into one turn. If `toolResults` is empty, skip the append rather than sending an empty user message.